A technical writer has been asked to tidy the instructions for a review agent in her team's Claude Code plugin. Some sentences begin "This agent will analyze...", others "I will analyze...", and she needs one voice.

Plugin-dev's system prompt design guide, part of its agent-development skill, settles it: a system prompt, the text that tells an agent how to work, is written in the second person because it addresses the agent. The guide marks the good and bad forms this way:

```
✅ You are responsible for...
✅ You will analyze...
✅ Your process should...

❌ The agent is responsible for...
❌ This agent will analyze...
❌ I will analyze...
```

Both third person and first person are ruled out. She rewrites "This agent will analyze..." and "I will analyze..." as "You will analyze...", and turns "The agent is responsible for..." into "You are responsible for...".